# How to run a Claude Code or Agent SDK container under gVisor with Docker

Use this procedure when an ordinary Docker container isn't enough isolation for your agent. Ordinary containers send their system calls directly to the host's kernel, so a vulnerability in that kernel could let code escape the container. gVisor places a userspace compatibility layer in the path. It intercepts syscalls before they reach the host kernel and handles most of them itself.

**Step 1: Install the runtime.** Install `runsc`, the runtime that Docker uses for gVisor.

**Step 2: Register it with the Docker daemon.** Add it to `/etc/docker/daemon.json`:

```json
{
  "runtimes": {
    "runsc": {
      "path": "/usr/local/bin/runsc"
    }
  }
}
```

**Step 3: Start the agent container with that runtime.** Here `agent-image` is the image that holds Claude Code or your Agent SDK application:

```bash
docker run --runtime=runsc agent-image
```

**Step 4: Compare your workload with the expected cost.** Overhead follows how much the work relies on system calls:

| What the agent does | Overhead under gVisor |
| - | - |
| CPU-bound computation | ~0%, because no syscalls are intercepted |
| Simple syscalls | ~2× slower |
| File I/O intensive work | Up to 10-200× slower with heavy open/close patterns |

A task that mostly computes should see almost no difference, while one that opens and closes files constantly can slow down sharply. In multi-tenant environments, or when the agent processes untrusted content, the additional isolation is often worth that overhead.